"A complete guide to building skills for Claude" applies to two kinds of skill, according to Anthropic's January 29, 2026 announcement. The first is the standalone skill, which works with Claude's built-in capabilities. The second is a skill that enhances an MCP integration. For readers who want it, the guide includes a dedicated section on MCP + Skills. In both cases a skill is a workflow taught to Claude once and applied consistently.